**An expired token, an absent token, an absent scope**

Picture three calls from an agent in a self-hosted Claude Managed Agents deployment to an MCP server. The first carries no token, the second carries an expired one, and the third carries a valid token without the needed scope. The server shouldn't act on any of them, because it first has to verify or introspect the token for issuer, expiry, scope, and audience. A missing token and an invalid token both earn `401`, so the first two calls get that status. The third call lacks only a scope and gets `403`.